Two developers at a fitness company, Sam and Noor, disagree about which draft of their workout-planning prompt for the Claude API is better. Each has a favourite example, neither can persuade the other, and both worry about flaws that neither example reveals.

The evaluation-first approach gives them data to work from. It runs a prompt through an evaluation pipeline, automated testing that produces objective metrics, and it offers four benefits. Developers can identify weaknesses before they become production issues. They can compare different prompt versions objectively, which resolves the argument between Sam and Noor. They can iterate with confidence based on measurable improvements. And they can build more reliable AI applications.

The pair would score both drafts in the pipeline, keep the stronger one, and measure each later edit in the same manner.